Three situations explain why a Claude API request wasn't retried on a second model. The outcome might not have been a safety classifier's refusal, which is the sole event that starts a retry. The request might have carried just the beta header, which has no effect alone. Or the call came from inside one of your tools, and the outer request's setting doesn't extend there. All three follow from how the `fallbacks` field works in server-side fallback (beta header `server-side-fallback-2026-07-01`).